# Network proxy keys on Claude Desktop devices that use the Enterprise Admin Console

An organization that runs Claude Desktop from the Enterprise Admin Console defines most settings in the console. The network proxy keys are an exception, because the console can't set them. A device that needs a proxy therefore keeps those keys in a managed profile. A managed profile is a macOS configuration profile, a Windows registry policy, or the Linux file `/etc/claude-desktop/managed-settings.json`.

A profile that holds the proxy keys and nothing else has a side effect on `relaunchEnforcementHours`, the key for the relaunch window. The device ignores the value that the console sets for this key and applies the default, which is 24 hours. An administrator who changes the value in the console sees no effect on these devices.

There are two ways to get a different value, and they differ in where the setting lives afterward.

The first way puts the setting in the profile. Add `relaunchEnforcementHours` and also `configRecheckIntervalMinutes`, the re-check key. Both keys have to be set there.

The second way leaves both keys in the console. Add `forceLoginOrgUUID` to the profile beside the proxy keys, and the console's relaunch window and re-check values apply. This key does more than decide where the two values come from: it also limits sign-in on that device to your organization. Choose this route only when that limit is acceptable for the people who use the device.

If 24 hours suits the fleet, a profile with only the proxy keys needs neither change.